Compaction on demand, a Claude Platform beta enabled with the `compact-2026-09-04` header, hands the decision about when to summarize a conversation to the calling application. The application sends a single request that includes the `compaction` parameter. Claude does not answer the latest message in that request. It returns a summary instead, and the conversation carries on from that summary in the requests that follow.